Server-Sent Events (SSE) streaming, at `GET /v1/sessions/{id}/events/stream`, is the option that delivers the events of a Claude Managed Agents session in real time. Two alternatives sit beside it. Polling, at `GET /v1/sessions/{id}/events`, hands back a paginated list of events right away. Webhooks reverse the direction of the call: Anthropic POSTs session state transitions to an HTTPS endpoint that you run. The first suits a client that follows a session live, the second a client that fetches when it chooses, and the third a server that waits to be called.